Idle can mean two things for a Claude Managed Agents session: the turn has ended, or the session has paused until the client acts. A loop that quits at the first idle event leaves early in the second case. The two are distinguished by the stop reason on the `session.status_idle` event, where `event.stop_reason.type` equal to `"requires_action"` signals the pause and anything else permits an exit. In TypeScript:

```typescript
for await (const event of stream) {
  if (event.type === "session.status_idle" && event.stop_reason.type !== "requires_action") {
    break;
  }
}
```